**Comparing hookify patterns for Bash, file and stop rules**

Rules in hookify, a plugin in Anthropic's claude-plugins-official repository, pair an event with something to check. The plugin's `/hookify` command file offers different pattern tips for three kinds of rule.

Bash rules look at commands. Two patterns are suggested, one for dangerous commands and one for specific tools:

```
rm\s+-rf|chmod\s+777|dd\s+if=
npm\s+install\s+|pip\s+install
```

File rules differ in having two kinds of target. The first suggestion below matches code patterns, while the second matches file paths:

```
console\.log\(|eval\(|innerHTML\s*=
\.env$|\.git/|node_modules/
```

Stop rules, which apply when the agent wants to stop, come with no sample regex. The advice for them is to check for missing steps, using the transcript or the completion criteria.

What the regexes share is their syntax. Hookify patterns are Python regular expressions written as raw strings, and they need no escaping in the rule file's YAML frontmatter. Python can therefore test any of them from the command line, with the real regex in place of `pattern` and sample input in place of `test text`:

```bash
python3 -c "import re; print(re.search(r'pattern', 'test text'))"
```

That test is one of the checks that the command file lists for a rule that does not trigger after creation. The others are confirming that the file is in the project's `.claude/` rather than the plugin's, reading the file to see that the pattern is correct, and verifying that the frontmatter contains `enabled: true`.